# Design note: replacing a polling loop with Managed Agents webhooks

**Context.** Our service starts Claude Managed Agents sessions and tells the requester when a session goes idle. Today a background job polls each session for its status. Holding an SSE stream open per session was the other candidate. A third route exists: Anthropic can send an HTTP POST, called a webhook, to an endpoint we host whenever a Managed Agents resource changes state. This note adopts that route.

**Hosting.** The receiving URL has to be HTTPS, listen on port 443, and have a hostname that resolves publicly. The internal hostname that the polling job runs on does not qualify, so the receiver gets a public one.

**What arrives.** A delivery does not carry the session itself. The payload is thin: it holds the event type and resource IDs and nothing more. The receiver therefore treats a delivery as a prompt to look something up, and reads the current state from the API.

**Dispatch.** Once the delivery is verified with the Anthropic Python SDK's `client.beta.webhooks.unwrap()`, the resulting `event` is routed by `event.data.type`:

```python
data = event.data
match data.type:
    case "session.status_idled":
        session = client.beta.sessions.retrieve(data.session_id)
        notify_user(session)
    case "vault_credential.refresh_failed":
        alert_oncall(data.vault_credential_id)
```

`notify_user` and `alert_oncall` are our own functions. The first branch performs the lookup that the thin payload calls for, using the session ID from the event. The second branch pages the on-call engineer with the ID of the vault credential whose refresh failed.

**Consequence.** The polling job is removed, and session lookups happen when an event arrives instead of on a timer.